Writing a Claude federation rule for an Idira Secure Workload Access (SWA) workload requires its full SPIFFE ID. On Kubernetes the ID ends, by default, in a namespace and a service account; on a Unix host it ends in a workload identifier:

```text
spiffe://<trust-domain>/<node-group>/ns/<namespace>/sa/<service-account>
spiffe://<trust-domain>/<node-group>/workload/<identifier>
```

These patterns are the default node group templates, and you supply the placeholder values. If yours is customized, or the IDs carry a pod or container name, treat it as a special case and look into it first.